A sales director at a logistics software firm tells the product lead, Tomás, that the team keeps losing to two rivals and needs more features. Tomás suspects that some of those deals were lost for causes engineering cannot fix.

The competitive-brief skill in Anthropic's product-management plugin (repository anthropics/knowledge-work-plugins) addresses this in its guidance on win/loss analysis, which examines why deals are actually won or lost. It says to distinguish product reasons, meaning features and quality, from non-product reasons, meaning pricing, brand, relationship and timing. Tomás would label each lost deal as one or the other.

The skill also says to calculate competitive win rates by competitor. For each rival, the question is what percentage of the deals involving that competitor you win. Tomás would work out that figure separately for each of the two rivals.